"I just need the salary cutoff, surely it's a known number," says an HR business partner preparing an offer for a new office manager. The `wage-hour-qa` skill, in the employment-legal plugin of Anthropic's claude-for-legal repository, tells Claude not to state a wage-and-hour or employment rule from memory. Its stated reason is that thresholds, exemption criteria and final-pay timing change frequently and vary meaningfully by state. Every answer is meant to rest on a researched, cited primary source, such as a statute, regulation, wage order or case, verified for currency, meaning confirmed as still operative. Claude is told to give a pinpoint cite, note the effective date, and say whether the rule was recently amended, indexed or is in litigation. If Claude cannot verify the current law, it is to say so and flag the point for attorney verification.